Five seconds against ten minutes is the comparison behind leaving a proposal line unpriced. An owner can fill an empty price in five seconds, whereas spotting a made-up figure takes ten minutes, if it is spotted at all. Labor rate is the owner's core economics, so a plausible number that slips through can cost the job or make it unprofitable. For a line with no comparable past job and no rate-card entry, Claude is told to ask the owner rather than fabricate. The rule and its reasoning appear under "an invented rate" in the proposal-builder gotchas file of Anthropic's Small Business plugin.